An event planner named Lucía leaves a venue meeting with three new to-dos in her head and no patience for filling in forms. Half of last month's list has also gone stale.

Anthropic's productivity plugin, from the knowledge-work-plugins repository, handles tasks through a markdown task list called `TASKS.md`, which Claude reads, writes and executes against. Lucía adds tasks in natural language. The plugin's README shows a request of this kind:

```
You: I need to review the budget proposal for Sarah by Friday,
     draft the Q2 roadmap after syncing with Greg, and follow up
     on the API spec from the Platform team
```

In that example, Claude adds all three tasks to `TASKS.md` with context. According to the README, Claude also tracks status, triages stale items and syncs with external tools.